**Service account workspace membership activity types in the Claude Compliance API**

`platform_service_account_workspace_member_added`, `platform_service_account_workspace_member_removed` and `platform_service_account_workspace_member_updated` are three activity types returned by `GET /v1/compliance/activities`, the activity feed of the Claude Compliance API. The first records a service account joining a workspace, the second records its removal from a workspace, and the third records a change to its workspace membership role. All three include two string fields: `service_account_id`, which identifies the service account, and `workspace_id`, which identifies the workspace.